# Saved Logins in Claude: An Overview

Some jobs that Claude does in its browser stop at a sign-in page. Saved logins address this. A user stores a website username and password once, and Claude can then sign in to that site for them when a task calls for it. The feature is in beta, and it is rolling out gradually to Pro, Max, and Ultra plans in the US.

Its scope is narrow. Saved logins are intended for the sites a user wants Claude to use, and they are not a substitute for a password manager. Once a password is saved, the user cannot view it or export it.

**Where the feature works**

| Supported | Not supported yet |
|---|---|
| Claude on the web | Claude for Android |
| Claude for Mac (macOS 15 or later) | Claude for Windows |
| Claude for iOS | Claude in Chrome |
| Claude Duet, except in the Android and Windows apps | |

Two browsers can use the stored credentials: the cloud browser, which runs on Anthropic's servers, and the built-in browser in Claude for Mac.

**Permission modes**

Every saved login carries its own permission mode, which decides whether Claude must get approval before signing in. The default is "Ask every time," and the alternative is "Always allow." Because the setting belongs to the individual login, one site can use the first mode while another uses the second, and the user can change the choice later.

Two things hold in both modes. Anthropic can see the site and the username. After Claude has signed in to a site, it can also stay signed in without asking again.